**My Zoom webhooks have been failing all morning and I'm not sure where to look. I figured the debug-zoom-integration skill in Claude's Zoom plugin would cover webhook trouble too. Is that right?**

Yes, webhooks are one of the failure types that the skill names. The debug-zoom-integration skill, part of the partner-built Zoom plugin in anthropics/knowledge-work-plugins, is meant for five kinds of failing work: auth, webhooks, SDK joins, MCP transport and real-time media workflows. Its description says to use it when these are failing "and you need to isolate the layer before proposing a fix." The order there is deliberate: the skill's aim is to work out which layer of the integration is failing first, and to propose a fix only after that layer has been isolated.